Charges from the refused Claude request stay on the bill after a discounted retry on another model: whatever was billed for the refusal, and any server tools that ran ahead of it, is not returned. Partial output from the refused request that gets included in the retry costs the normal input price. All three items fall outside fallback credit, the Claude Platform beta (`fallback-credit-2026-07-01`) whose discount applies to tokens the refused request read from cache.